**Zero data retention (ZDR) and standard commercial retention for Claude Code**

Zero data retention (ZDR) is an option that qualified accounts can get for Claude Code on Claude for Enterprise. The standard Enterprise plan does not include it. An organization's account team enables ZDR for that specific organization after confirming eligibility. Without ZDR, the standard period applies: Anthropic retains Claude Code data from commercial users, meaning Team, Enterprise, and API users, for 30 days.